**My tooling spawns a new shell per command. Now that I've set up the console on my self-hosted Claude Managed Agents server, what changes in how I call Compose?**

From the console setup onward, `docker compose` commands run with `COMPOSE_FILE` set to `docker-compose.yml:docker-compose.oidc.yml`. Because your shells don't keep variables between commands, put the assignment in front of every Compose command, not just the first. Keep the `env -u` prefix as well, which stops your shell's `ANTHROPIC_*` values from reaching the server:

```bash
COMPOSE_FILE=docker-compose.yml:docker-compose.oidc.yml \
  env -u ANTHROPIC_BASE_URL -u ANTHROPIC_API_KEY -u ANTHROPIC_AUTH_TOKEN \
  docker compose logs -f cma-server
```

The console is an optional part of this development stack. An agent doing the setup for someone should add it only when that person asks.